Prerequisites for Enterprise Frontier Safeguards (EFS, beta) on Claude Platform on AWS number three, and all should be ready before setup:

* The Admin role in the Claude Console, which you get by signing in as **Admin** from the **Claude Platform on AWS** service page in the AWS Console
* Access to EFS for your organization
* IAM permissions for your IAM principal